**Q: New to this. I assumed the health and metrics URLs on the Claude Code self-hosted orchestrator were localhost-only, or at least needed a token. True?**

Neither is true by default. The orchestrator, the process that runs your `spawn-runner` hook for on-demand runners, answers `/healthz` and `/metrics` without credentials and serves them on every network interface.

To serve them on loopback only, start it with `--health-host 127.0.0.1`. That doesn't hide them completely: any process that shares the orchestrator's loopback interface, such as another container in its pod, can still read both endpoints. Clients that connect over the network stop working once the flag is set, so check them first. Self-hosted environments are in public beta on Team and Enterprise plans.